**How to screen Claude Messages API requests before sending them under version `2026-10-21`**

Version `2026-10-21` of the Claude API turned several request patterns into 400 errors on the Messages API. A screening step in a Python test suite can find them ahead of an upgrade.

**Step 1: Confirm where the version is set.** Each request must carry an `anthropic-version` header. A hand-built HTTP client sends it explicitly, as in `anthropic-version: 2026-10-21`. Anthropic's client SDKs set it on the caller's behalf.

**Step 2: Flag the removed parameters.** `temperature`, `top_p`, and `top_k` were removed in this version. Sending any one of them returns a 400 error on every model, so switching models is not a workaround.

```python
REMOVED = ("temperature", "top_p", "top_k")

def removed_params(request_body: dict) -> list[str]:
    return [name for name in REMOVED if name in request_body]

assert removed_params({"top_k": 5}) == ["top_k"]
```

Run the function over every request template, including shared defaults that get merged in late.

**Step 3: Inspect `assistant` messages.** Messages consist of typed content blocks. A `document` block placed directly in an `assistant` message now produces a 400 error. Look for code that assembles assistant turns from stored attachments.

**Step 4: Inspect `user` messages.** A `text` block whose `citations` array is non-empty is rejected with a 400 error when it appears in a `user` message. The rule applies at two levels: when the `text` block sits directly in the message, and when it is nested inside a `search_result` block. A check that only scans top-level blocks misses the second case.

**Step 5: Fail the build on any match**, then correct the offending requests before sending traffic with the new version.